A logging strategy for Model Context Protocol (MCP) integrations has three parts:

* **Structured logging**: use consistent formats, include context, add timestamps, and track request IDs.
* **Error handling**: log stack traces, include error context, track error patterns, and monitor recovery.
* **Performance tracking**: log operation timing, monitor resource usage, track message sizes, and measure latency.